Someone tracing where the Anthropic Java SDK's code lives will find it in two places. Core SDK logic sits in `anthropic-java-core`, an artifact with no OkHttp dependency. The classes `AnthropicOkHttpClient` and `AnthropicOkHttpClientAsync` are exposed by `anthropic-java-client-okhttp`, the artifact that depends on OkHttp. A third artifact has no logic of its own and serves to depend on those two and expose the APIs of both. That third one is `anthropic-java`.